"Why does it react to my type errors, yet I still have to click through the checkout screen myself?" a mobile developer asks a colleague over lunch.

Delba de Oliveira's July 22, 2026 article on verification loops in Claude Code explains the split. Verification is how agents check their work before responding. According to the article, Claude already does some of it by observing the deterministic signals in a codebase, including type checkers, linters, tests and runtime errors. Whatever Claude can't infer becomes the steps a developer takes to check a feature manually, and her walk through the checkout screen is one of those steps.

Such manual steps can be transformed into verification loops, iterative processes in which Claude checks and attempts to fix the work. She would begin by writing down what she does each time, and most commonly encode it as a skill.